**Reading a refused mod drawing on an older Claude Code release**

Shrinking the tree is not necessarily the fix when a Claude Code release older than v2.1.307 refuses a mod's drawing. Those versions used one report for every tree that failed validation at any render site, oversized or not, so the stated reason tells you what to correct. At two sites, `AbovePrompt` and `Pane`, the report closed with `; the engine drew its own`. The report in question was the `ui.render (<site>) refused:` line, which from v2.1.307 indicates a size limit.